**Q: I assumed that restoring the database on self-hosted Claude Managed Agents leaves session files on disk alone. Do I need to save anything?**

Yes, two groups of sessions lose their `/workspace` files after sandboxes start:

- sessions that you just archived while redoing the changes that the restore undid
- sessions that are newer than the backup

Copy the `/workspace` files of both groups while sandboxes are still stopped. In the restore order, this comes after you've paused agents again and repeated your archives and deletes, and before you start workers and sandboxes. If you bring sandboxes up first, those sessions lose their files.